**Linting only after Claude changes a file**

Grace writes front-end code and runs her linter by hand after each change Claude Code makes, often forgetting. Running it after every action, including file reads, would waste time.

A Claude Code hook on the `PostToolUse` event solves this. A hook is a handler that runs automatically at a lifecycle point, and its `matcher` filters when. For five events (`PreToolUse`, `PostToolUse`, `PostToolUseFailure`, `PermissionRequest`, and `PermissionDenied`) the matcher is compared with the tool name, which is the `tool_name` field of the JSON input. Example values are `Bash`, `Edit|Write`, and `mcp__.*`.

Grace adds this to a settings file, so the script runs only when Claude writes or edits a file:

```json
{
  "hooks": {
    "PostToolUse": [
      {
        "matcher": "Edit|Write",
        "hooks": [
          {
            "type": "command",
            "command": "/path/to/lint-check.sh"
          }
        ]
      }
    ]
  }
}
```